Dispatch in Claude Cowork is a legacy place where scheduled tasks could be created, and those tasks are affected when Dispatch turns off for an account. Tasks created there that are still on the person's computer stop running at that point. Tasks that already moved to the cloud keep running. For that reason, check your scheduled tasks before setting one up again.